Mid-conversation `role: "system"` messages, which carry operator instructions inside `messages[]` in the Claude API, are not supported everywhere. Decide whether to send one from the model ID and the platform, not by catching an error. Where they aren't supported, put the operator instruction in a user-turn `<system-reminder>` block, which embeds it as text within the user's message.